**User notice in Anthropic's government request policy**

Under Anthropic's policy on governmental requests, users receive notice if their data is requested. Notice is withheld when Anthropic believes that it is legally prohibited from giving it, or when other rare exceptions apply. Those exceptions include situations where a child is at risk of harm and cases of emergency, which are given as examples and not as a closed list.